The `org_idp_connection_*` activity types in the Compliance API's `GET /v1/compliance/activities` feed track identity provider (IdP) connections. `org_idp_connection_created` means an identity provider connection was added to the parent organization. `org_idp_connection_updated` means a connection's settings were changed. `org_idp_connection_deleted` means a connection was removed from the parent organization, and the settings that referenced it were removed along with it.